Electronic lab notebooks, experimental protocols and study data stored in Benchling can all be read by Claude, which lets a researcher ask about a study's design, its analytical protocol or its results in one conversation. Claude gains this access only after the link to the Benchling workspace has been made. The feature that provides the link is the Benchling connector.